Claude Managed Agents, now in beta, is one of the two ways to build with Claude. It runs the agent loop and the agent's tools on the developer's behalf. This is the main contrast with the Messages API, the other way to build, where each request and any agent loop are written by the developer.